**Q: I recall someone at Quora saying Anthropic's Batches API saved engineering time as well as money. Am I remembering that right?**

Yes. Andy Edmonds, Product Manager at Quora, was quoted in Anthropic's October 8, 2024 announcement of the Message Batches API. He said the API "provides cost savings while also reducing the complexity of running a large number of queries that don't need to be processed in real time." He called it very convenient to submit a batch and download the results within 24 hours instead of running many parallel live queries for the same result, and added: "This frees up time for our engineers to work on more interesting problems."